A Claude data export can arrive as more than one ZIP file. Some newer chats may be placed in a separate ZIP, and in those chats long tool results may be shortened and some details left out. A large export may also spread its list of artifacts over several ZIP files. Each ZIP file belongs in its own folder when unzipped, since files with the same name may overwrite each other.